**Q: We share property definitions across MCP tool schemas with `$ref`. Do the header mappings survive that, or do we maintain them separately?**

They survive. In SEP-2243 (created 2026-02-04, Final), the Model Context Protocol design for Streamable HTTP headers, `x-mcp-header` marks a tool parameter for mirroring into an HTTP header and lives in the property definition itself. When schemas are composed, extended or referenced using `$ref`, the annotation travels with the property. The alternative, a separate metadata structure, would have needed complex synchronization logic to stay consistent. It would also have needed a mapping mechanism, such as JSON Pointer or property paths, to tie headers to properties, adding implementation complexity and room for errors. Changes after finalization are found in the current MCP specification.